**Can I pickle the result of `parse()`?**

*I gave up long ago on pickling messages from `parse()` in the Python SDK because of that odd `ParsedMessage[TypeVar]` class. Still a dead end?*

It works since version 2.17.0 of the Anthropic Python SDK, released on 2026-12-03. In that release `parse()`, the tool runner and message threads began returning `ParsedMessage` or `ParsedBetaMessage` itself, as `stream()` does, instead of a generated subclass named `ParsedMessage[TypeVar]`. The same change applied to `ParsedTextBlock` and `ParsedBetaTextBlock`. Two results followed: these messages can be pickled, and `repr()` no longer shows `[TypeVar]`. If you have tests that compare `repr()` output containing `[TypeVar]`, update them when you move to 2.17.0 or later.